Skills and plugins in Claude Cowork package work at different scales. A skill, which is a reusable playbook folder, packages a specific workflow so that anyone on a team can run it and get the same quality result. A plugin bundles several skills and connectors into one installable package built around a job.